The spreadsheet that a two-person team uses to forecast costs for their legal-transcript summarizer holds one discount figure for repeated prompt text, copied across every Claude model, and the overnight bulk jobs are priced by guesswork.

Anthropic's full price list, including batch discounts and prompt caching rates, is on the Claude Platform Pricing page: https://platform.claude.com/docs/en/about-claude/pricing.

Each model needs its own row, because the price of a cache read differs by model. Cache reads cost 2.5% of the base input price on Claude Fable 5.2, Claude Mythos 5.2, Claude Fable 5.1 and Claude Mythos 5.1; 5% on Claude Opus 5.6, Claude Opus 5.5, Claude Sonnet 5.6 and Claude Sonnet 5.5; and 10% otherwise. On the verification-required Claude Mythos 5.1, that is $0.25 per million tokens against $10 input. Batch API requests are 50% off input and output.